**Local or server-side classifier for Claude Code auto mode on Bedrock, Vertex and Foundry**

On Bedrock, Vertex and Foundry, Claude Code's auto mode had two classifiers to choose from in version 2.1.273: a local one and the platform's server-side one. That release, dated September 15, 2026, changed the default to the local classifier and qualified the choice with the words "for now". Users on those platforms who wanted the server-side classifier instead could select it by setting `CLAUDE_CODE_AUTO_MODE_SERVER=1`.